**Sparing analyst agents from relearning an API each session**

Analyst agents on a desk that reads SEC filings would otherwise rediscover the data-pulling API every session. Anthropic's research-desk workshop, a Claude Managed Agents exercise in the cwc-workshops GitHub repository, avoids this with a written manual for pulling SEC data. One upload via the Skills API makes it available; it is then attached to the analyst agents, shared among them, versioned, and loaded on demand. That manual is the workshop's custom Skill, stored in the file `skills/edgartools/SKILL.md`.